Tomás is writing a Python email reply tool for a Model Context Protocol (MCP) server, and one question keeps causing bugs: does an empty list mean "no recipients" or "use defaults"?

```python
def reply_to_email_thread(
    thread_id: str,
    content: str,
    recipient_list: List[str] = [],
    cc_list: List[str] = []
) -> None:
```

The MCP proposal SEP-1034 (created 2025-07-22, Final) uses this very tool to illustrate elicitation with defaults. Elicitation lets a tool request information on demand, so `recipient_list` and `cc_list` can leave the signature:

```python
def reply_to_email_thread(
    thread_id: str,
    content: Optional[str] = ""
) -> None:
```

The code then looks up the participants from the original thread and prepares an elicitation request that offers them as default values. Tomás no longer needs logic for the different combinations of empty lists. SEP-1034 is a historical record, and the current MCP specification defines the authoritative requirements.